Hana runs a recipe-publishing tool in which Claude writes and revises draft files, and she wants an activity feed that separates looking at a file, writing one and swapping a phrase. At present she compares file listings by hand. The beta Claude Messages API separates these cases in the `text_editor_code_execution_tool_result` block, the result of the `text_editor_code_execution` server tool. The block requires `content` and `tool_use_id` and accepts an optional `cache_control`. Its `content` is one of four things: an error, a view result, a create result or a string-replace result. The create result has the type `text_editor_code_execution_create_result` and a boolean `is_file_update`.

```json
{
  "type": "text_editor_code_execution_tool_result",
  "tool_use_id": "srvtoolu_abc123",
  "content": {
    "type": "text_editor_code_execution_create_result",
    "is_file_update": false
  }
}
```

Hana's feed can label each event by the kind of `content`, and it can read `is_file_update` on create results.